**Getting a user's skill into the organization library**

To place a skill in the organization library of a Claude Team or Enterprise organization, a user doesn't have to be an owner. The **Publishing** setting must be on, and if its value is "Requires review," an owner approves the skill before it reaches the library. How an owner chooses to offer the skill then decides whether recipients are able to remove it. A skill distributed like this is called published to the organization, as distinct from owner-provisioned, peer-to-peer shared, or group-shared skills.